**Swapping or removing a customer-managed key**

*Q: We attached the wrong AWS KMS key to a Claude Platform workspace. How do I detach it and pick the right one?*

You can't do that on the existing workspace. Attaching a customer-managed key (CMEK) is permanent, which rules out both detaching the key and replacing it with another one. On Claude Platform, the way to use a different key is to create a new workspace with that key and move your traffic over.

Rotation is a separate matter. Rotating the key material within the same key is supported, and it needs no change in the Claude Console. That helps with routine rotation, but it won't fix your case, because the workspace stays tied to the same key.